An architecture firm's agent writes building specifications that take the model many minutes to produce. The firm's relay returns each reply in one piece, and a proxy in front of it gives up after two minutes of silence. Short answers succeed, and the specifications never arrive.

The firm runs self-hosted Claude Managed Agents on the `gateway` provider with streaming off. When only long replies fail without streaming, the fix is to raise read timeouts so that they match `limits.model_call_timeout`, which is 20 minutes by default. This covers the model gateway and also its proxies, so the developer changes the two-minute proxy as well as the relay.

It's worth confirming first that streaming really is off. That holds only for the `gateway` provider with `inference.gateway.streaming` off, the default for the `bedrock-invoke` and `vertex-raw-predict` formats. With streamed replies, the fix is to turn off gateway buffering instead.